**When a change to `workflows` takes effect**

`workflows`, the switch for dynamic workflows in a Claude Managed Agents agent's `multiagent` block (beta), reaches a session once, at the moment the session is created. The session keeps its own copy. An agent update made afterwards leaves every existing session as it was, and sessions created later copy the updated value. The setting is part of the `multiagent_20261001` type, which is not available on Amazon Bedrock.